A startup sells an automated code-review service and is weighing a move to AWS. Today's design has the platform attach customers' repositories, store their access tokens, and call the startup's server when something happens in a session. The lead developer needs to know which pieces survive the move.

Claude Managed Agents on Amazon Bedrock (beta) lacks all three: GitHub repository resources, credential vaults and webhook notifications are not available. Four other features are also missing there:

* Dreams
* Dynamic workflows
* Fast mode
* Session outcomes

Any part of the review service that relies on one of these seven needs a different design before it moves. AWS's page "Claude Managed Agents preview availability and limitations" says more about where the API on Amazon Bedrock differs from the Anthropic-hosted service and what to use instead.